# Design Note: Moving Claude Code Conventions into Plugins

**Problem.** CLAUDE.md files hold instructions for Claude Code, and giving each directory its own file works well at first. As a codebase grows, the arrangement becomes hard to govern. Conventions drift apart, files go stale, and the root file has no owner. Repairing this typically falls to the team that maintains the repository's Claude Code setup, not to each developer working in one area.

**Approach.** Conventions and reference content leave always-loaded CLAUDE.md and move to mechanisms that load on demand: skills, plugins, and MCP servers. This note covers the first two.

- A skill is reference material that Claude loads only when the task makes it relevant.
- A plugin bundles skills, hooks, and commands under a version. The platform team owns it and can install it for every developer through managed settings.

Shared skills go into a plugin when they need a version history of their own or have to work across repositories. One team then updates them in one place. Their `plugin-name:skill-name` namespace rules out collisions with skills that packages define locally.

**Remaining gap.** A teammate who starts Claude in an unfamiliar part of the tree cannot tell which plugin that area's owners maintain.

**Mitigation.** A `SessionStart` hook supplies the signal, because Claude Code puts any plain text the hook prints to stdout into Claude's context before the first prompt. The hook script takes the launch directory from the hook input, finds it in a path-to-plugin map committed to the repository, and prints a recommendation, which Claude relays in its first reply.